`tool_use` blocks record tool calls in Claude Compliance API local session transcripts, which cover Claude Enterprise sessions on users' machines. Each sits in an assistant message, and its `input` is a JSON-encoded string rather than an object:

```json
{
  "type": "tool_use",
  "id": "toolu_01AbCdEfGhIjKlMnOpQrSt",
  "name": "Read",
  "input": "{\"file_path\":\"tests/auth_test.py\"}",
  "truncated": false
}
```

The outcome appears in a user-role message as a `tool_result` block carrying `tool_use_id`, `name`, `is_error`, `truncated` and a `content` array of `text` entries.